**How can I tell whether Claude Code sees my Synapse.org connector?**

*I connected Synapse.org in Claude, signed in to Claude Code with that same account and restarted it. How do I check it worked? What if it's missing?*

Run this command in Claude Code:

```
/mcp
```

Look through the list for the claude.ai section and check that the Synapse.org connector appears there. If you don't see it, go to the end of that section and select Show unused connectors. Keep in mind that the setup depends on Claude Code being signed in to the same Claude account in which you connected Synapse.org; `/login` switches accounts, followed by a restart of Claude Code.